Each request sent by the Anthropic TypeScript SDK (`@anthropic-ai/sdk`) can be recorded as a span, the unit of work in a trace, and delivered to the observability platform your team uses. The condition is on the application's side: it has to register a tracer provider. The SDK feature behind this behavior is OpenTelemetry tracing, and the provider in question is an OpenTelemetry tracer provider.